Anthropic's Agent Skills announcement included customer statements about Box, Canva, and Notion. Skills are folders of instructions, scripts, and resources that Claude loads when needed. One statement said Skills teach Claude to work with Box content, turning stored files into PowerPoint presentations, Excel spreadsheets, and Word documents that follow an organization's standards. Another said Canva plans to use Skills to customize agents and bring Canva deeper into agentic workflows. A third said that with Skills, Claude works seamlessly with Notion, with less prompt wrangling on complex tasks and more predictable results.